**`Added to PATH` and `Setup notes:` in Claude Code installer output**

`Added to PATH` in the Claude Code installer's output means the installer updated your PATH, the list of directories your shell searches for programs. Do what the `Next:` line says, such as opening a new terminal.

`Setup notes:` means you should follow the fix printed with one of these messages:

- macOS and Linux: `Native installation exists but ~/.local/bin is not in your PATH.`
- Windows: `Native installation exists but C:\Users\you\.local\bin is not in your PATH.`